"Which protections come built in?" a brewery's operations lead asks the contractor whose agent logs fermentation batches in a desktop program. The contractor had assumed most of them did.

Five steps precede running the beta computer toolset (Claude Python and TypeScript SDKs) on anything but a throwaway machine: isolate the desktop, gate real-effect actions with `confirm`, keep terminals, run dialogs, and launchers off the desktop unless the task needs one, refuse input the desktop shouldn't honor, and treat the screen as untrusted. The SDK applies exactly one of them, the gating, and it does so through the `confirm` approval callable that the contractor passes in. The remaining four fall to his driver, the code operating the desktop, and to his deployment. Refusing bad input, for example, means his driver raises `ToolError` (throws it in TypeScript). The security considerations for the computer use tool apply as well.